Once Anthropic has approved a customer for Enterprise Frontier Safeguards (EFS), the platform serving that customer has two things to get right on each call to the Claude API: the workspace it sends through, and the customer's identity. The workspace depends on the kind of request. The identity is the user profile ID stored with the customer record, and it goes in the `anthropic-user-profile-id` header every time. A platform onboarding its very first EFS customer holds back real requests until it has verified the setup.